Students, educators and administrators who want to bring AI thoughtfully into their educational environment are pointed by Anthropic's higher education page to four resources. Two are titled by audience: "AI Fluency for educators" and "AI Fluency for students". The other two are "AI Fluency: Framework & Foundations" and "Teaching AI Fluency". All four come from Anthropic Academy.